# Review comments on a team runbook for Claude Code artifact feedback

The draft below describes how a team handles comments on artifacts, the pages Claude Code publishes to claude.ai. It assumes Claude Code v2.1.228 or later, where a session watches the artifacts it publishes for comments.

```text
1. Post the public link so anyone who opens it can comment.
2. When you send Claude a comment, it always replies with no approval.
3. To turn replies off for the day, press Ctrl+C.
4. To pause replies briefly, press Ctrl+X Ctrl+K twice, then ask Claude to resume.
```

**Line 1:** Incorrect. Someone whose only access is the public link can't add comments and doesn't see them. Public sharing leaves existing threads in place, and the owner and editors can still read and reply.

**Line 2:** This holds only in a permission mode that lets Claude post without asking. Outside plan mode, when posting needs approval, the terminal shows `Comments are waiting on Artifact: <name>`, and Claude asks once to read the thread and again to post. Add that if a later comment brings no notice, the user should ask Claude to read and reply.

**Line 3:** Ctrl+C is the temporary option. A single press at an idle, empty prompt pauses replies on all watched artifacts, and they start again after the user's next message.

**Line 4:** The description is backwards. Pressing `Ctrl+X Ctrl+K` twice within 3 seconds ends replies on every artifact for the rest of the session, and asking Claude to resume won't undo it. The chord also stops every running background subagent, which the runbook should warn about.